`/api/swa/trust-domains/<trust-domain-name>` on `https://<tenant-subdomain>.secretsmgr.cyberark.cloud` is the Secrets Manager API endpoint that returns an Idira Secure Workload Access (SWA) trust domain. Here the tenant subdomain is `acme`, the trust domain is `prod.example.com`, and `TOKEN` holds a Secrets Manager access token:

```bash
curl -sS "https://acme.secretsmgr.cyberark.cloud/api/swa/trust-domains/prod.example.com" \
  -H "Authorization: Token token=\"$TOKEN\"" \
  -H "Accept: application/x.secretsmgr.v2+json"
```

Take `jwt.discovery_endpoints.oidc_discovery_url` from the response and cut `/.well-known/openid-configuration` off its end. The remainder is the issuer URL for Claude Workload Identity Federation.